Following the reconnect procedure restores a Claude Managed Agents (beta) client whose stream dropped in the middle of a live text preview. It has two steps: reopen the stream, and list the event history, which for a session is `GET /v1/sessions/{session_id}/events`. The history includes any buffered events emitted while the client was disconnected, among them the `agent.message` that the preview was waiting for. The `event_delta` events themselves are not there and are not replayed.